**C2PA on Claude outputs: which downloads carry it?**

On the Claude API, signed C2PA Content Credentials come with supported image, video and audio files that Claude produced using the code execution tool. Files created by skills are part of that group. The credential is present when you download the file through the Files API, using the `file_id` from the Messages response that generated it. The conditions are narrow, so keep all of them in mind: the platform is the Claude API, the file is a supported image, video or audio file, and Claude generated it through code execution or a skill.